The `tests/` folder of a Claude Code mod holds that mod's tests, which run with a command like this one for the `diff` mod:

```
claude plugin test mods/diff
```

A test file takes its name from what it covers under `hooks/`, so `register.test.ts` goes with `hooks/register.ts` and `git.test.ts` goes with `hooks/git/`. Inside are its imports, the tier the mod loads in, such as `tier('builtin')`, and one `describe` titled with that name. Anything several tests share sits under `tests/fixtures/`, one export per file.